Priya, a market analyst who writes a little Python, has a research assistant that answers one question per run and then exits. Her teammates want to ask it follow-up questions, so it needs to stay running and listen on a port.

The Claude Cookbook notebook "Hosting your agent" (published May 22, 2026) covers this as tier 1b, the hybrid Docker setup for a research agent built with the Python Claude Agent SDK. It places a small FastAPI server, `hosting/server.py`, in front of the agent so that conversations can continue. She starts it with docker-compose:

```bash
cd hosting/docker && docker compose up --build -d
```

The command builds the `research-agent` image and starts the container, and the agent is then served on `http://localhost:8000`. The server has no authentication of its own and trusts whoever calls it; auth is the job of a gateway.